A quality engineer keeps seeing `4471B` in one export and `PN-4471-B` in another, and wants an overnight report to treat them as one part without silently merging anything else. Claude for Manufacturing handles this with approved normalizations, which are spelling fixes the user has accepted. They are not asked about at onboarding. Each time the user says yes to a fix, the `data-consolidate` skill writes one row for that rule, as in the plugin's example:

```markdown
| Rule | Source spelling | Matches | Approved by | Date |
|---|---|---|---|---|
| format drift | `4471B` | `PN-4471-B` | J. Okafor | 2026-10-13 |
```

Every later run, attended or overnight, applies the rules on that list and no others.